**Q: Don't I have to add charts and cell colors myself afterward? I thought Claude's xlsx skill only filled in tables.**

You can request formatting and charts in plain language, right in the prompt for Claude's `xlsx` (Excel) skill. The portfolio example in the Claude Cookbook's financial Skills notebook (Python, configured for `claude-sonnet-5-5`) includes these lines:

```text
Apply conditional formatting: green for gains, red for losses.
Add a bar chart showing top 5 holdings by value.
```

They belong to the "Portfolio Overview" sheet. On the "Sector Analysis & Risk" sheet, directly after the allocation data, the prompt adds:

```text
Include a pie chart of sector allocation.
```

Conditional formatting colors cells according to their values. All three requests are ordinary sentences placed in the part of the prompt that describes the sheet they apply to.